Code that deletes files through the Claude API's Compliance API can learn which file was removed by reading the response. The Delete file endpoint, `DELETE /v1/compliance/apps/chats/files/{claude_file_id}`, performs a deletion that cannot be undone and reports the deleted file's ID as a string, for example `claude_file_xyz789`. The response field that carries this ID is `claude_file_id`.